**Q: My lockfile changes aren't in the main list of the Claude Code `/diff` pane. I'm guessing they're folded away rather than dropped? And can I look at what one earlier turn changed?**

Your guess is right. Noise, meaning lockfiles, generated files and test files, is listed apart and folded until you ask for it. Files that changed before the session started are treated the same way.

For an earlier turn, use the pane's picker. It shows that one turn's edits, read from the session's messages, instead of the working tree, and it lists at most 63 turns, in pages. Note that where the session has no git repository, `/diff` says so and opens nothing, though it still closes a pane that is open.